**Design note: fitting an MCP server to a Claude Enterprise MCP tunnel**

An MCP server that Claude reaches through an MCP tunnel sits behind the proxy and tunnel client of the tunnel stack that you deploy. Four areas shape its design.

**Addressing.** The proxy reaches MCP servers over IPv4 and nothing else, so the server needs an IPv4 address. That address must fall within an allowed range. The default allows just the RFC 1918 private ranges, and you can allow a further range. For any address outside the allowed ranges, the proxy logs `IP validation failed`.

**Duration.** A tool call has up to 240 seconds, a figure set by the size and timeout limits for connectors. Each tool's work should fit inside it.

**Repetition.** Staying under 240 seconds doesn't guarantee completion. The tunnel client's connections close routinely, at any hour, and a call in progress can fail when they do. The member or Claude then has to send it again. Risk grows with call length, so long-running tools should be safe to call more than once. A tool that builds a report, for instance, should leave a correct result if it's invoked twice for the same report.

**Sign-in.** Auto-connect with Enterprise Managed Auth doesn't work through a tunnel. Each member therefore completes the OAuth sign-in to the MCP server. If the OAuth authorization server has a route on the tunnel, that route uses one of the tunnel's 100. Exceeding 100 routes stops the stack's tunnel client from connecting and takes down all of its routes.